A rollout plan for charging Claude spend back to cost centers doesn't need a line item for switching on API access. What it does need is confirmation that the Claude Enterprise organization is eligible, because access is granted only to eligible organizations, and for them nothing has to be turned on. That holds for the beta Admin API for project tags, which reads and sets cost labels on claude.ai projects.